**Claude Tag and product counsel compared: who handles what in Anthropic's marketing legal review**

Anthropic's legal team reviews every blog, landing page, email and other piece of collateral ahead of public release. Claude Tag, which brings Claude into chat tools like Slack, takes the first look at marketing assets in a dedicated channel. The table shows how the work divides, according to Anthropic's August 28, 2026 post "How Anthropic employees use Claude Tag."

| Task | Claude Tag | Product counsel |
|---|---|---|
| Flags on an asset | Lists them with specific instructions for addressing them and works directly with the requester | Is brought in for the issues that remain |
| Issues needing legal sign-off | Tags the appropriate product counsel | Can quickly review the flagged statements |
| Weekly changes to the shared instructions | Reviews the week's counsel feedback each Friday and proposes an update | Molly Villagra receives the proposal for her approval |

The Friday review is a routine that Villagra, herself a product counsel, created by instructing Claude to carry it out.

Both sides face the same incoming work. Short items such as one-paragraph social copy share the queue with 2,500-word blog drafts, planning documents that have a dozen-plus tabs, and email series with multiple variants across multiple touchpoints. Volume rises in the days before a product launch, when the marketing team can add dozens of different assets on a tight deadline while the usual collateral keeps arriving.